**Reproducing a rare response on purpose**

Sana is a QA engineer testing a support dashboard built on the Claude API. The dashboard shows Claude's reasoning next to each answer, and she knows the reasoning occasionally arrives encrypted instead of readable. Her current method is to rerun prompts over and over, hoping the case turns up so she can see whether the page crashes.

The dashboard uses extended thinking, and the encrypted case is a redacted thinking block, returned when Claude's thinking process gets flagged by internal safety systems. Waiting for it is unnecessary. For testing purposes, a developer can force Claude to return a redacted thinking block by sending a special trigger string.

Sana can send that string in a request with extended thinking enabled, then watch how the dashboard reacts. This helps her confirm that the application handles redacted responses gracefully without crashing.